# Anatomy of a create request that carries a compaction summary

On the Claude API, Claude Platform on AWS and Claude in Microsoft Foundry, a message thread (an append-only conversation stored by the API) can use threshold compaction, a beta that summarizes context at a token trigger. The summary arrives in a `compaction` block, and you start a new thread from it with a body like this one:

```json
{
  "model": "claude-opus-5-6",
  "max_tokens": 16000,
  "system": "You plan itineraries for a travel desk.",
  "thread": { "type": "create" },
  "context_management": {
    "edits": [{ "type": "compact_20260112", "pause_after_compaction": true }]
  },
  "messages": [
    {
      "role": "assistant",
      "content": [
        { "type": "compaction", "content": "Summary: the user wants four days in Lisbon in May and asked for hotel ideas." }
      ]
    }
  ]
}
```

**`model`.** It must support threshold compaction, as Claude Opus 5.6 does. Claude Opus 4.5, Claude Sonnet 4.5 and Claude Haiku 4.5 answer the edit with a 400 error.

**`context_management`.** Removing the edit from any request that includes a `compaction` block also produces a 400 error.

**`messages`.** The `assistant` message with the block comes first. If the request ends with an `assistant` message, the block has to be its only content. A violation might still yield a reply while the API stores nothing, and the 404 error shows up on the following continue request.

**Headers.** Send `message-threads-2026-08-12` and `compact-2026-01-12`. Leave out `task-budgets-2026-03-13`, the task budgets beta header. With it, the block might come back with a value in `encrypted_content`, and a create request holding such a block is served without being stored. An application that needs task budgets sends its conversation without `thread`.